Anyone asking what was actually altered in round two of an eval hillclimb on a Claude app gets two pieces of evidence: the diff for that round and the opening line of its change description. The description lives in a file named `change.md`. Showing its first line and the diff for all rounds is a requirement of an extra hillclimb results page, the static HTML page built in addition to `report.html` to present round-by-round results.